**My SEP pull request has been open upstream since before MCP changed its release process. Do I have to close it and refile in a Working Group repo?**

You don't. Under the transition rules of SEP-3398, the Model Context Protocol (MCP) process proposal accepted on 2026-10-14, existing upstream PRs for SEPs (MCP proposals) remain valid and keep their numbers, discussions, and completed decisions. Before its next formal review, though, your proposal must obtain sponsorship from a Working Group or the Core Maintainer group and enter the review queue. If it was already accepted, it retains that acceptance, but it must still meet the release-readiness requirements.